Older examples of uploading files for Claude include a beta header that new code should not copy. Today a TypeScript program on `@anthropic-ai/sdk` 0.119.0 or later works with the Files API through `client.files` and sends no beta header at all:

```typescript
import Anthropic from "@anthropic-ai/sdk";

const client = new Anthropic();
const meta = await client.files.retrieveMetadata("file_011CNha8iCJcU1wXNR6q4V8w");
console.log(meta.filename, meta.size_bytes);
```

When reviewing an existing codebase for leftovers from the beta, the string to search for and remove is `files-api-2025-04-14`.